Every request from your applications to a self-hosted Claude Managed Agents server includes the server API key, yet port 8400 serves only plain HTTP. Clients outside the Kubernetes cluster therefore should not connect until something terminates TLS ahead of the server. That component is an ingress or load balancer placed in front of the `cma-server` Service. A reply of `{"status":"ok"}` is what to expect when you verify the setup externally with `curl -s https://<host>/cma-server/healthz`.